Each MCP server added to a Claude Managed Agents agent config connects the agent to a third-party service and brings a credential requirement with it. It is the suggested connection whenever the job names a service such as GitHub, Linear or Slack. The credential is noted when the server is chosen and collected later, at session setup. Linear MCP, for instance, means a Linear API token has to be ready at kickoff.